**`caller` on browser toolset tool use blocks**

`caller` is an optional field on the tool use blocks of the browser toolset in the Claude API's beta Messages reference. Its type is `BetaToolUseCaller`. The field records which party invoked the tool call: either the model directly, or a server tool acting on the model's behalf. It appears on blocks such as `BetaBrowserFindToolUseBlock` and `BetaBrowserFormInputToolUseBlock`, and because it is optional, a block may not include it.

```
caller: optional BetaToolUseCaller
```